**`save_db()` and `load_db()` on `VectorDB`**

`save_db()` and `load_db()` handle persistence for `VectorDB`, the Python embedding store in the Claude Cookbook guide "Classification with Claude". `save_db()` writes the embeddings, the metadata and a JSON-serialized query cache into a pickle file, and it runs after data is embedded and after every search. `load_db()` restores all three, raising a `ValueError` when the file is missing. Setup is `vectordb = VectorDB()` followed by `vectordb.load_data(data["train"])`.

```python
def save_db(self):
    data = {
        "embeddings": self.embeddings,
        "metadata": self.metadata,
        "query_cache": json.dumps(self.query_cache),
    }
    with open(self.db_path, "wb") as file:
        pickle.dump(data, file)

def load_db(self):
    if not os.path.exists(self.db_path):
        raise ValueError(
            "Vector database file not found. Use load_data to create a new database."
        )
    with open(self.db_path, "rb") as file:
        data = pickle.load(file)
    self.embeddings = data["embeddings"]
    self.metadata = data["metadata"]
    self.query_cache = json.loads(data["query_cache"])
```